**Our gym runs on Movena. Is there some way to ask Claude about our leads and who's been checking in, or is that only useful for members?**

It serves both groups. The Claude marketplace lists a plugin called Movena that connects Claude to Movena, and the listing describes separate uses for each kind of user. Gym owners and staff can ask Claude about leads, member check-ins, bookings and their gym. Members of the gym use the same plugin for a different purpose, which is asking Claude about their own training. As an owner, your questions about leads and check-ins fall squarely within the staff side of what the Movena plugin covers.